**64 and 256 characters: run and phase text**

`name` and `description` (`Name` and `Description` in C# and Go) label workflow runs and their phases in Claude Managed Agents (beta). A run is one execution of an agent-written program, and phases are its stages. The server shortens a `name` to 64 characters and a `description` to 256, with identical lengths for runs and for phases.